**Got `unauthorized_client` exchanging an authorization code for Sign in with Claude. I thought any failed exchange burns the code. Do I have to send the user through sign-in again?**

Not in one specific case. When signing in with Claude (a Beta Service), a code exchange returns `unauthorized_client` if **Offline access** was turned off after the person approved a request that included the `offline_access` scope. This refusal doesn't use up the code. Turn **Offline access** back on from the app's **Permissions** tab, then send the same code again before it expires.

If that isn't the cause of `unauthorized_client` on your code exchange, contact your Anthropic account team.